**Selecting an organization that belongs to a different customer**

A person approving a link in the Claude Platform OAuth linked billing beta might pick a Claude organization that belongs to another of the developer's customers. The clue is a mismatch: the app hears that the organization is already connected, yet not one of this customer's user profiles is linked. The remedy is a second approval, with a request that the person look carefully at their choice of organization. The error behind this is `user_profile_already_linked`, its description starting `This organization already has an active connection`.